Different kinds of information about an engagement go to different places in the litigation-legal plugin from Anthropic's claude-for-legal repository. Client, counterparty, matter type, key facts and overrides belong in `matter.md`. Dated entries for events, decisions, drafts and reviews go in `history.md`. Unstructured working notes are kept in `notes.md`, and what skills produce for the matter can be placed in an optional `outputs/` subfolder. Together these make up the matter folder, `matters/<slug>/`.